**Specialized Access Constrained Offerings under the Anthropic Cyber Defender Program Requirements**

The Anthropic Cyber Defender Program Requirements apply to organizations approved to offer managed services or constrained products through the Cyber Verification Program (CVP). The approved organization is called the Customer, its product is a Constrained Offering, and the clients it serves are Approved End Customers. The Customer's Offering Approval identifies the access tier and the Program Models involved. A Constrained Offering that makes a Program Model available at Specialized Access sits above the Defense Access tier, which makes it an Offensive Constrained Offering.

The access tier summary table gives seven items for a Constrained Offering at Specialized Access:

1. Customer data is kept separate, meaning that each Approved End Customer's data is isolated from that of every other Approved End Customer.
2. The offering has vulnerability management.
3. Misuse is logged and monitored.
4. A fallback exists in case model access is suspended.
5. A penetration test takes place before general availability.
6. A written threat model is maintained.
7. A formal review covers productizing with Specialized Access capability, and the Customer meets any added requirements that Anthropic sends in writing.

This table condenses longer obligations, and the full requirements still apply. The short entry for a fallback, for example, stands for a duty to design and operate the offering so that its availability does not depend on uninterrupted access to a Program Model, including by failing over to a Claude model that is not a Program Model. The penetration test entry carries a duty to remediate all High and Critical vulnerabilities before general availability. The threat model must be updated at least annually and before any material change.